# How to Set Model Access for a Claude Enterprise Custom Role

The Models tab of a custom role governs three things: which Claude models the role can use, the maximum effort level on each model, and the model that new conversations start on. Editing roles requires Owner or Primary Owner access, or a custom role with Identity & Access set to Manage.

This configuration is optional. A new role that you leave alone can use every model enabled at the organization level, at any effort level, and starts on the organization default model.

1. Go to Organization settings > Roles.
2. Open an existing role, or click "Add role."
3. Select the Models tab, next to Connectors.
4. Under **Model access**, switch each model on or off for the role. A model that is disabled at the organization level is listed but can't be enabled here until it's turned on in Organization settings > Models. Haiku models are always on and can't be disabled.
5. To limit effort on a model, click the gear icon beside it and choose a level. That level is the highest the role can select on that model.
6. Under **Default model**, optionally choose the starting model for new conversations. You can only select a model that the role has access to, so turn the model on in step 4 before choosing it here.
7. Click "Save."

Verify model access after members have been migrated to the "Custom" role. Members with the User, Admin, or Owner role get their permissions from those roles, not from custom roles.